How much can one blog post become? In one worked case, a post on AI-powered marketing analytics yielded 8 carousel slides for LinkedIn in PowerPoint format, 10 tweets in a thread, and 5 emails ordered as problem, solution, evidence, then implementation. It also yielded podcast talking points, an infographic outline specifying colors, typography and layout, and a tabbed interactive HTML page presenting everything together. This package is what Claude produced on Claude.ai in the Claude Academy example on adapting content across platforms.